**We'll just eyeball whether each change to our Claude app looks meaningful. Do we need anything more formal?**

You need a number, and you need it before round 1. In a cost-reduction search it is called the noise bar, and it answers "how big must a delta be to be believed?" Get it by running the unchanged config repeatedly and seeing how far the results move without any edit.

One extra step applies when the thing being tuned is itself a stochastic generation, for example a built index or wiki instead of a fixed prompt. Such an artifact can vary from one build to the next. Run a no-change rebuild control, which means rebuilding with nothing altered, and measure that build variance before judging any edit.